**Following what happens in Zoom breakout rooms on Windows**

An app on the Zoom Windows Meeting SDK can learn how many seconds remain before breakout rooms close from `onBOStopCountDown`:

```cpp
void onBOStopCountDown(unsigned int nSeconds) override {
    std::cout << "[BO] Rooms closing in " << nSeconds << " seconds" << std::endl;
}
```

A host's invitation back to the main session arrives in `onHostInviteReturnToMainSession(const zchar_t* strName, IReturnToMainSessionHandler* pHandler)`, a broadcast in `onNewBroadcastMessageReceived(const zchar_t* strMsg, unsigned int nSenderID)`, and a status change in `onBOStatusChanged(BO_STATUS eStatus)`. The Zoom plugin's example listener, in Anthropic's knowledge-work-plugins repository, overrides all four from `IMeetingBOControllerEvent`.